Halfway through a session on a comic-book inventory app, the developer asks her agent to write down its method for cleaning publisher names as a reusable skill file in the mounted code. She expects the new skill to be available on the next turn, and it is not.

Claude Managed Agents (beta) loads skills from a GitHub repository when a `github_repository` resource mounts it, and it looks in the root `.claude/skills` directory. Discovery happens once for each session, using the repository state checked out at session start. A skill added afterward was not part of that state.

To use it, she gets the skill into the root `.claude/skills` directory on GitHub and creates a new session. If the skill sits on a branch, she sets `checkout` to `{"type": "branch", "name": "publisher-skill"}`, because the default branch is checked out otherwise.